"Can search engines even read our recipe site properly, and could we describe our pages to them better?" asks the editor of a small cooking publication.

Two items in the technical checklist of the `/seo-audit` skill answer her. The skill belongs to Anthropic's marketing plugin in the anthropics/knowledge-work-plugins repository. For structured data, it has Claude look for opportunities to add schema markup, with types such as FAQ, HowTo, Product, Article, Organization and Breadcrumb. For crawlability, meaning whether search engines can crawl the site, it checks the robots.txt configuration, whether an XML sitemap is present and accurate, canonical tags, and noindex/nofollow usage.

The skill treats both as technical foundations that affect crawlability and rankings. The editor runs `/seo-audit` with the site's URL and picks either a technical SEO check or the default full site audit.